# Questions about Get Session Thread on Amazon Bedrock

Get Session Thread (Amazon Bedrock) is the endpoint of the Claude API's beta Managed Agents interface that retrieves one execution thread of a session.

**Which Anthropic headers does it accept?**
There are two, and each is optional: the string `anthropic-version` and `anthropic-beta`, an array of AnthropicBeta values. Anthropic's example request sends both:

```bash
-H 'anthropic-version: 2026-10-21' \
-H 'anthropic-beta: managed-agents-2026-04-01'
```

**Where is the permission policy for the agent's tools?**
In the example response it is inside `agent.tools`. The array holds one toolset of type `agent_toolset_20260401`, which has a `configs` array and a `default_config`. That default is `enabled: true` with `permission_policy: {"type": "always_ask"}`.

**How many web searches did the thread run?**
Look at `usage.server_tool_use`, which counts `web_search_requests` and `web_fetch_requests`. The example shows 3 and 0.

**Where are the token counts?**
They are also under `usage`: `input_tokens`, `output_tokens` and `cache_read_input_tokens` sit directly in it, and `cache_creation` splits into `ephemeral_1h_input_tokens` and `ephemeral_5m_input_tokens`. The same object reports `active_seconds`.

**Does the response include a cost?**
The example has `usage.list_cost`, with `amount` given as the string `"2500"` and `currency` as `"USD"`.

**Can one session have several threads to retrieve?**
Yes. On Amazon Bedrock, a Managed Agents session always has one primary thread and may have child threads as well, from zero upward.